**Q: I'm curious what Claude Code actually keeps when it auto-compacts after a "Prompt is too long" error. Could I lose the message I just sent?**

In the normal case, automatic compaction summarizes your oldest exchanges and keeps the newest ones. When it can't summarize any whole exchange, Claude Code falls back to a last resort: it keeps your newest prompt word for word and summarizes everything that came before. If the conversation doesn't end with your prompt in that situation, it summarizes the entire conversation instead.

The fallback is skipped when the content carried forward would hold no model reply and less than about 1,000 tokens of your text; run `/clear` then. Before v2.1.269, compaction failed whenever no whole exchange could be summarized, so such a session hit the error again on every turn.